**Eligible for Enterprise Frontier Safeguards, with nothing to set up**

In one AWS environment, access to Claude Opus 5.6 on Amazon Bedrock depends on being eligible for Enterprise Frontier Safeguards, yet you don't configure those safeguards to get it. The model is also available there solely with zero data retention. Your AWS account team is the contact who can say whether your account is able to use it. That environment is AWS GovCloud (US).